A recipe-app design assistant sends its full chat to be summarized, and its developer is surprised that the newest exchange gets folded into the summary along with the rest.

That is how on-demand compaction works on the Claude API: every message in a compaction request is summarized. To preserve recent turns verbatim, leave them out of the request. This approach is keep-tail compaction, in beta on select models with the header `compact-2026-09-04`.

Suppose the history has two turns and the second should be kept. The compaction request carries only the first:

```json
{
  "model": "claude-opus-5-6",
  "max_tokens": 16000,
  "messages": [
    {"role": "user", "content": "Help me name the main entities in the data model."},
    {"role": "assistant", "content": "Start with Recipe, Ingredient, and Step."}
  ],
  "compaction": { "type": "summarize" }
}
```

The returned summary block is then placed in front of the second turn.